An Etsy seller who has a folder of product photos and videos and many listings to put them on can find a tool for that job in the Claude marketplace (claude.com/marketplace/plugins). The same tool also sets the main photo of a listing and writes alt text for images. It is the plugin named Bulk Photo & Video Upload for Etsy.